`auth:` is where a `ClaudeLanguageModel` receives its credential in the beta Claude for Foundation Models Swift package, and it offers three modes. `.appAttest` lets you ship with no back end, `.proxied` sends requests through a back end you run, and `.apiKey` is for iterating in development. Keep `.apiKey` out of released builds: anyone can pull the key from a shipped app and make requests billed to your account.

```swift
ClaudeLanguageModel(name: .sonnet5, auth: .apiKey("YOUR_API_KEY"))
```